**Q: I'm filling in a reference table of Claude Platform features for our internal wiki. What goes in the HIPAA column for the advisor tool?**

Put "Not eligible". The advisor tool is the beta feature that lets a faster executor model consult a higher-intelligence advisor model partway through generation, and a `/v1/messages` request that includes the `advisor` tool falls outside HIPAA eligibility.

If your table also has a zero data retention column, that cell gets a different value: "Eligible (restrictions apply to Covered Models)". Covered Models, such as Claude Opus 5.6, require 30-day data retention unless your organization qualifies to use them with zero data retention. Keep the two columns separate, because the advisor tool qualifies for zero data retention with that restriction and does not qualify for HIPAA.